**Which Mythos versions think adaptively on bedrock-runtime?**

*Putting together a model matrix for our team. We call Claude through Amazon Bedrock (bedrock-runtime), and I don't want to guess at the Mythos row.*

The Mythos row has two entries: Claude Mythos 5.2 and Claude Mythos 5.1. Claude Mythos 5 and Claude Mythos Preview aren't listed for this platform.

For the rest of your matrix, adaptive thinking on Amazon Bedrock (bedrock-runtime) is available through the Messages API on Claude Fable 5.2, 5.1 and 5; Claude Opus 5.6, 5.5, 5, 4.8, 4.7 and 4.6; Claude Sonnet 5.6, 5.5, 5 and 4.6; and Claude Haiku 5.5. Adaptive thinking lets Claude determine for each request whether to think and for how long. Keep this entry apart from plain Amazon Bedrock, which has a different model list.